Claude Opus 5.6 is the recommended starting point on Claude Platform for most workloads when the right model is unclear. Claude Fable 5.2 is the choice in two cases: the work involves demanding reasoning or long-horizon agentic tasks, or evals (the developer's own tests of output quality) still fall short on Claude Opus 5.6 at higher effort. One caution covers both models. If an organization uses zero data retention, it should review the data retention requirements before committing to Claude Opus 5.6 or to Claude Fable 5.2.